**Claude Tag fields in Get Per-User Token Usage**

`claude_tag_category`, `claude_tag_user_id` and `slack_channel_id` describe Claude Tag (Claude in Slack) usage on rows of the Claude API's legacy Get Per-User Token Usage report (Claude Enterprise plan, `read:analytics` scope). Each is populated only when it is in `group_by[]`.

```json
"claude_tag_category": "dm",
"claude_tag_user_id": "U0123ABCDEF",
"slack_channel_id": "C0123ABCDEF"
```

`claude_tag_user_id` is a Slack user ID, not a claude.ai user ID, and cannot be combined with `group_by[]=rbac_group_id` or the `rbac_group_ids[]` filter. The report leaves out Claude Tag usage in Slack channels and includes one-to-one direct messages only for members who have connected a Claude account.